Jonas looks after a shared component library. Claude comments on most pull requests, but two have received nothing: his own draft, and a contribution from a contractor's fork. He suspects a misconfiguration.

The silence is expected. Code Review, the managed service in which Claude reviews GitHub pull requests, skips both drafts and pull requests from forks when it runs automatic reviews. For either kind, someone has to request the review with a comment command such as `@claude review`.

Jonas posts that command as a new top-level comment on each open pull request, on one line at the start of the comment. He needs write, maintain, or admin permission, and for the fork that means write access to the base repository. A **Claude Code Review** check run titled **Code review queued...** confirms that the request was accepted.